Teaching AI Fluency, the Claude Academy course for educators, recommends two things for its learners. The first is active teaching or curriculum development responsibilities. The second is access to an AI chat tool for hands-on practice. Examples in the course use Claude.ai, but that tool is not required, because any chatbot will work.